Yuki inherited a legacy codebase where function names no longer describe what the functions do. An automated review warned that `getConfig` had no caching, apparently judging by its name, and she spent half an hour proving the comment wrong.

When findings from Code Review, the Claude Code pull request reviewer, turn out to be mistaken, the repository's `REVIEW.md` can require evidence before a class of finding is posted. That file holds review-only instructions, and both the agents that find issues and the agents that verify them receive it. Yuki adds this:

```markdown
## Evidence

Behavior claims need a `file:line` citation in the source, not an
inference from naming.
```

She places it in the root `REVIEW.md` on a protected default branch, because some instructions need that setup.